**Q: Our plant layout is a DWG, and it shows the ground floor plus a mezzanine. Can I just hand that to the floor-view setup in Claude for Manufacturing?**

Not in that form. The `daily-production-report` skill reads a floor plan as a PDF or an image. A DWG or other CAD file cannot be read directly, so the skill has Claude say so and ask for a PDF or image export. The mezzanine raises a second limit, because setup handles one floor per drawing. When a plan shows more than one floor or a mezzanine, Claude is told to point that out, ask for one floor at a time, and set up the main floor first. Other floors are not supported yet.